# Troubleshooting API keys under centralized management

These entries apply to Claude's centralized management (beta, Enterprise plans), where a parent organization manages company-wide settings at admin.claude.com for its child organizations, the separate Claude organizations beneath it.

**An existing key can no longer use its compliance scopes.**
Look at the Compliance API switch on the console's API keys page. It controls the Compliance API for every organization under the parent, and while it is off, existing keys can't use compliance scopes. Turning it on also turns on compliance event logging for every organization.

**A key is missing from the API keys page.**
Only parent-level keys are listed there. A key scoped to a single child organization stays in that organization's admin settings.

**A key shows a child organization's name with a warning icon.**
That key was created from the child organization but works across every organization. It keeps working, and you manage it in the parent console. Keys created in the parent console show the parent's name in the Organization column.

**A child organization admin can't turn a disabled key back on.**
Child admins can't re-enable a key that works across every organization, and they can't create one. A parent owner or admin can re-enable it from the key's actions menu, which also offers disable and delete.

**A key can't read sign-ins or changes to Require SSO.**
Those are parent-level events, which a key scoped to one organization can't read. Use a key that works across every organization.

**A removed admin's key is still active.**
This is expected. Parent-level keys belong to the parent organization and outlast their creator's removal, so disable or delete the key yourself if it should stop working.